**Our IdP admin gave me an OAuth client ID and secret for the token endpoint. How do those two map onto self-hosted Claude Managed Agents settings?**

The ID goes in the config, and the secret goes in a file that the config points to:

```yaml
inference:
  credentials:
    exchange:
      client_id: "cma-gateway-client"
      auth:
        type: client_secret_basic
        secret_file: /run/secrets/oauth-client-secret
```

`inference.credentials.exchange.auth.type` takes `client_secret_basic` or `client_secret_post` for a client secret, and either one requires `inference.credentials.exchange.auth.secret_file`. Note that `client_id` sits beside `auth`, not inside it, and is required whenever `exchange.auth` is set. This applies to model gateways using `inference.credentials.supplier: oauth_exchange`, and the exchange still needs `token_url` and `grant_type`.